**Where Claude Code puts oversized output, MCP task state, and connector files**

Each of these is kept under `~/.claude/` only until the `cleanupPeriodDays` retention period passes:

- A big tool output, an overlong message of yours, or a full-size image from a Model Context Protocol (MCP) tool goes to `projects/<project>/<session>/tool-results/`.
- Data that lets a resumed session track running MCP tasks, and unread results of finished ones, goes to `projects/<project>/<session>/mcp-tasks/`.
- A file that Claude saved from a connector goes to `projects/<project>.<hash>/connector-downloads/`.